An engineering director is asked by her finance partner for one real example of an AI agent paying off on maintenance work, with numbers attached. She wants figures from a named company, not a demo.

Anthropic's customer case study on Spotify gives two. Spotify built a background coding agent, one that works on code changes autonomously rather than in an interactive session, on the Claude Agent SDK. According to the case study, the agent saved up to 90% of engineering time on complex code migrations, measured against the time engineers would have spent writing those migrations by hand. It also generated more than 650 pull requests per month that were merged into production.

When she repeats these numbers, she keeps the qualifiers: 90% is an upper bound for complex migrations, and both figures are as reported in Anthropic's case study.